Renaming a Pinterest board, editing the text of an existing Pin, or moving and deleting content can be done from Claude with the MakeBox for Pinterest plugin, and every such change needs the user's approval. Listing and creating are available as well. This reviewing and organizing of the user's boards, sections and existing Pins is the job of `manage-boards`.